Zero data retention (ZDR) does not cover batch processing on Claude Platform. The status for the `/v1/messages/batches` endpoint, which belongs to the Message Batches API, is "Not eligible." Two properties of the feature explain the status: batch data has a 29-day retention period, and asynchronous processing needs storage, because requests and responses are held on the server until the batch completes and the results are collected.